**I rerun notebook cells constantly. Will the Claude Cookbook's Pinecone example try to make the index twice, and how does it know a new index is usable?**

The February 2024 Python notebook on retrieval-augmented generation with Pinecone handles both concerns. It lists existing index names and creates the index only if the name is missing. After creating it, the code polls the `ready` status with one-second sleeps until the index is initialized, then connects with `pc.Index`.

```python
import time

index_name = "amazon-products"
existing_indexes = [index_info["name"] for index_info in pc.list_indexes()]

if index_name not in existing_indexes:
    pc.create_index(
        index_name,
        dimension=1024,
        metric="dotproduct",
        spec=spec,
    )
    while not pc.describe_index(index_name).status["ready"]:
        time.sleep(1)

index = pc.Index(index_name)
```

`pc` is the Pinecone client and `spec` is the `ServerlessSpec` that sets cloud and region. On a first run, the index shouldn't exist yet.